**Finding the answer when `result` is only a short follow-up**

Sometimes the `result` field from a non-interactive Claude Code run with `--output-format json` contains a brief follow-up rather than the answer the script wanted. This can occur when work that Claude started in the background triggers another turn, since `result` carries the last turn's text alone. On Claude Code v2.1.353 or later, Claude's previous answer is kept in the `earlier_results` array of the `claude -p` response. This jq filter prints those answers followed by the final text:

```bash
jq -r '.earlier_results[]?, .result'
```